Priya is building a code-review bot with the Claude Agent SDK. After each run she copies the prompt, the tool calls and the agent's answers into her own JSON log, because she wants to come back to a review the next morning and carry on.

She can drop the homemade log. The Claude Agent SDK already keeps a session, which is the conversation history it accumulates while an agent works. A session holds four kinds of content: the prompt she sent, each tool call the agent made, each result those tools returned, and each response the agent gave. The SDK writes this history to disk automatically, so she can return to it later without writing any persistence code. To go back, she sets the continue or resume option on `query()`, through `ClaudeAgentOptions` in Python or `Options` in TypeScript.